**I want clients of my MCP server to stay signed in, so I added `offline_access` to the scopes my server advertises. Good idea?**

Take it out. The Model Context Protocol (MCP) authorization specification (2026-07-28) says that MCP servers, as protected resources, SHOULD NOT include `offline_access` in two places: the scope in the `WWW-Authenticate` header, and `scopes_supported` in the Protected Resource Metadata document (RFC 9728). The reason is that a refresh token is not something your resource requires for access.

Refresh tokens are settled between the client and the authorization server. A client that wants them may request `offline_access` when the authorization server's metadata lists it in `scopes_supported`, and the authorization server decides whether to issue one.